# How a server adds task support step by step under MCP SEP-1686

These steps follow the design in SEP-1686, a Model Context Protocol proposal created on 2025-10-20 and preserved as a historical record of the experimental tasks feature in the `2025-11-25` specification. The draft specification moves tasks into the `io.modelcontextprotocol/tasks` extension (SEP-2663), so the current specification governs new work. A task augments a request so that its state and result can be fetched later by task ID.

1. **Pick the first operations.** The server decides which requests support task augmentation, and it can start with high-value operations.

2. **Leave other request types as they are.** For a request type without task support, the server ignores the task metadata and processes the request normally. Task information sits in `_meta`, so the request parameters stay valid and complete. The feature is purely additive and backward compatible.

3. **Use one set of management methods.** `tasks/get` and `tasks/result` behave uniformly for every request type. Tools, resources and prompts need no separate asynchronous patterns.

4. **Log for audit.** As the receiver of task-augmented requests, the server SHOULD log task creation, completion and retrieval events, and SHOULD include session or auth context in the logs when it is available.

5. **Expand over time.** Actual usage patterns can guide what comes next. Tasks were designed as a generic mechanism, specific to neither tools nor methods, in order to maximize protocol simplicity and flexibility. Beyond tool calls, the request types that can carry task metadata include `resources/read`, `prompts/get`, `sampling/createMessage` and any future request types.

None of these steps calls for a protocol change or version negotiation.